**Missing `Role` enum after upgrading the C# `Anthropic` package to v13**

A line like this one, valid in v12 of the Claude API C# SDK, has to be rewritten for v13 (API version `2026-10-21`):

```csharp
Messages = [new() { Role = Role.User, Content = "Hello, Claude" }],
```

The `Role` enums that lived in `Anthropic.Models.Messages` and `Anthropic.Models.Beta.Messages` have been removed, and `MessageParam` and `BetaMessageParam` are now unions of three classes each, one per role. Delete the `Role` assignment and pick the class that matches the role. An implicit conversion turns that object into the union, so for a user turn `new UserMessageParam("Hello, Claude")` goes straight into `Messages`.